**"New report" in Claude smart reports**

Clicking "New report" in Analytics > Smart reports (claude.ai/analytics/insights) starts a smart report, an analysis of how a team uses Claude, available on Claude Enterprise plans once the feature is turned on. The steps that follow are:

1. Type a name.
2. Select a team or department, where that option is available.
3. Select a date range.
4. Select the products to include.
5. Preview how many sessions will be sampled.
6. Click "Add files" to add documents that help Claude tailor the report.
7. Choose who to share it with.
8. Choose a report template, questions, and any custom insights.
9. Click "Create report."